**Writing pages for customers and machines at once**

Anthropic's small-business plugin, kept in the anthropics/knowledge-work-plugins GitHub repository, includes a skill called seo-ai-visibility. One of its reference files, `content_rewrite.md`, covers how to write web pages that read well to a customer and quote accurately when a machine reads them. The guide's position is that these two aims "are the same thing more often than the SEO industry admits."

The guide orders a page in four parts. The opening two sentences answer the question the page is about. Specifics follow: prices, timelines, what is included, what is not, and where the business works. Context comes third, meaning why the service matters, how the work is done and what to expect. The page closes on one clear next step, such as call, book or ask.

The answer goes first for a reason that applies to both audiences. Machines quote openings, and people read openings and leave if the answer is missing. According to the guide, most small-business pages run the order in reverse, with three paragraphs of company history, then the answer, then a phone number in the footer.

Sentence-level wording matters as well. The guide calls a passage quotable when it states a specific, checkable fact in a complete sentence. "Tune-ups start at USD 89 and take about an hour." qualifies, while "Competitive pricing on our comprehensive service." does not. Likewise "Family-owned since 2009. NJ HVACR license 19HC00123400." replaces "Decades of trusted experience." Adjectives are unquotable, the guide says, because they give a machine nothing to verify and a customer nothing to act on.